Reading stdout straight away from a bash code execution result skips a needed step in the Anthropic Go SDK: the block may hold an error. Its content is a union, so the program first asks which kind it received. An error carries `ErrorCode`; a normal result carries `Stdout`, `ReturnCode` and a list of generated files in `Content`. The test, on a `BashCodeExecutionToolResultBlock` named `b`, is whether `b.Content.Type` equals `"bash_code_execution_result"`.

```go
case anthropic.BashCodeExecutionToolResultBlock:
    if b.Content.Type != "bash_code_execution_result" {
        fmt.Println("error:", b.Content.ErrorCode)
        continue
    }
    fmt.Println(b.Content.Stdout, b.Content.ReturnCode, len(b.Content.Content))
```